**Ctrl+X then an arrow key in a Claude Code mod's pane**

Ctrl+X followed by an arrow key resizes a pane drawn by a Claude Code mod, as long as that pane has keyboard focus. A pane is a sidebar beside the transcript in a wide fullscreen terminal, or a framed region above the prompt otherwise. Left or Up gives the pane more room, and Right or Down gives the room back. When the pane sits beside the transcript, it stops widening at 45% of the terminal's width.